**Interleaved threads make a session hard to follow**

*Grouped my Claude Managed Agents spans by session, and steps from different threads are all mixed together. I just want to follow a single one from top to bottom.*

Switch the grouping attribute to `gen_ai.conversation.id`. On Managed Agents OpenTelemetry spans, each of which records one step such as a model request or a tool use, that attribute holds the session thread ID, so each group is one thread. Then sort the group by start time, and it reads as a transcript of that thread.

The mixing comes from `anthropic.session.id`, which covers a whole session, and a session can have several threads when multiagent orchestration is on. To see the messages themselves on the spans, you need the Full content mode.